**Q: Halfway through my dynamic workflow a failure notification popped up, and then the workflow launched again. Am I redoing and paying for everything from scratch?**

A: Mostly not. When a stage of a Claude Code dynamic workflow (a background orchestration script that coordinates subagents) fails mid-run, for example because an agent exhausted its structured-output retries, a failure notification appears and Claude typically relaunches the workflow. Agents that already completed return cached results, so the retry mostly redoes the failed stage. The retry isn't free, though, so expect the cost to rise accordingly. In the Python Agent SDK, a logger that prints `TaskNotificationMessage` events like this shows the failure as `[Failed]`:

```python
print(f"[{msg.status.capitalize()}] {msg.summary}")
```

What you saw is resumability at work. It applies within the same session only.